**Q: Apart from the loan work, did Claude speed up anything else at MVB Bank? I'm curious about the step where you study a process before automating it.**

That step got much shorter. According to Anthropic's case study on MVB Bank, process improvement reviews that took 40 hours take 2 hours with Claude. The case study names two consequences of the shorter review. Each new automation starts sooner, and it builds on assets the bank already governs. Those assets include MVB's existing technology and its "digital workers," the reusable automations that the bank builds to take on routine manual work. The drop from 40 hours to 2 is a separate result from the bank's loan operations workflow, which went from 6 hours to 30 minutes.